**A readable record of a prior authorization review**

For regulatory compliance and later review, a payer gets a detailed written justification of each assessment made with Anthropic's Prior Authorization Review skill from the anthropics/healthcare repository. The report is written in Markdown for people to read, and it closes with a footer recording a timestamp and system version. Claude generates it in Step 5b of the Intake & Assessment subskill, right after the medical necessity assessment, and saves it as `outputs/audit_justification.md`.